A city parks department wants an agent to assess 120 tree-survey zones. The developer's script starts every helper the moment the plan is ready, so she has been asking the model to plan only ten zones at a time and stitching the batches together by hand.

Planning size and running size can be separate numbers. Claude Platform's Python orchestration mode example, in which a Workflow tool fans subtasks out to parallel subagents, defines one constant for each:

```python
MAX_CONCURRENT = 10
MAX_TOTAL_SUBTASKS = 2 if DOC_TEST_MODE else 200
```

`MAX_TOTAL_SUBTASKS` limits what the model may queue in one Workflow call: 200 in a normal run, with the `DOC_TEST_MODE` environment variable unset. `MAX_CONCURRENT` limits how many subagents are active simultaneously. All 120 zones fit in one call, while at most ten run at any moment.

The example's PHP port is an exception: it runs sequentially and ignores `MAX_CONCURRENT`.